A pull-request reviewer built on the Claude API sends the team's long style guide at the start of each request. After turning on reuse of that repeated opening, the developer changed her capacity calculation to subtract the guide's tokens, assuming they no longer took up space. Large diffs soon began hitting the limit earlier than her numbers predicted.

Prompt caching does not work that way. A cached prompt prefix still sits in the context window, the text Claude can reference while generating a response, and its tokens count like any others. What caching changes is the price paid for those tokens.

Her calculation should add the style guide back in full. The token counting API can estimate a request's usage before it is sent, and for agentic reviews, tool result clearing, a context editing strategy, clears old tool results.